With cluster access but no certificate file on her laptop, an engineer at an online bookstore has to work out which certificate authority (CA) her Helm install depends on. The install is a Claude Enterprise MCP tunnel that lets Claude check warehouse stock.

The certificate is already in the cluster. On release 3.0.0 or later, a Helm install without your own server certificate holds it base64-encoded under `ca.crt` in the `mcp-tunnel` secret, so one pipeline fetches, decodes and fingerprints it:

```bash
kubectl -n mcp-tunnel get secret mcp-tunnel -o jsonpath='{.data.ca\.crt}' | base64 -d |
  openssl x509 -noout -fingerprint -sha256 | cut -d= -f2 | tr -d : | tr A-F a-f
```

She compares the 64 hexadecimal characters with **Certificates** on the tunnel's page. An install with another install name uses that name in place of `mcp-tunnel`. Before 3.0.0, the Anthropic account team provides the fingerprint, and no certificate should be revoked until then.